An engineering manager, Elena, suspects that very long prompts make up a growing share of her organization's token usage. So far her evidence is a few anecdotes from developers who paste in entire codebases.

She can measure it with the `context_window` dimension of the Claude API's Get Token Usage By Dimension endpoint, which is in beta and needs an API key with the `read:analytics` scope or an Admin API key:

```
GET /v1/organizations/analytics/usage?starting_at=2026-02-01T00:00:00Z&group_by[]=context_window
```

Each row's `group.context_window` is the context-window pricing tier of the usage, either `0-200k` or `200k-1M`. The field is null unless `context_window` is in `group_by[]`. Even on grouped rows it can be null when there is no context-window tier, as with code execution, so Elena's chart needs a third category alongside the two tiers.